Some identity providers put the same structure in every token's subject. For those issuers, a Claude API federation rule can match on the start of the subject, which should name your organization or project and also the branch or environment. The field for this is `subject_prefix`. Despite its name, it demands an exact match with the whole subject unless the value ends in `*`.